**Permissions exclusive to the Primary Owner**

The Primary Owner of a Claude Team or Enterprise organization holds two security and data permissions that no other built-in role has: requesting data exports and requesting Primary Ownership transfers. Owners share many other permissions with the Primary Owner, such as billing and modifying roles, but they cannot make these two requests. Admins and Users cannot make them either.